A log line ending in "starting at `messages.2`" tells you where your history first diverged from the conversation that produced a replayed Claude thinking block. Do not build a parser that requires this closing sentence, since it is phrased differently for different edits and is sometimes absent. It belongs to the 400 text that the Claude Messages API returns on preserved-thinking models such as Claude Fable 5.1 when `thinking.block_binding.prefix_mismatch_behavior` is `"error"` (beta header `thinking-binding-controls-2026-08-01`). That text is the sentence form of the diagnosis in the unpublished `anthropic-thinking-prefix-mismatch` header, meant for code that never sees headers.